Getting Claude's output from a Boto3 call to Amazon Bedrock's `bedrock-runtime` endpoint takes a decoding step. Fetch the response's `body`, call `.read()` on it, parse the result as JSON, and then look up `content`:

```python
response_body = json.loads(response.get("body").read())
output = response_body.get("content")
```

Serialization is also the caller's job on the way in, where the request dictionary is turned into a string with `json.dumps(...)`. That string is passed as `body` to the method that returns `response`, which is `invoke_model`.